A radio-advertising tool stores each client's spending limit as whole dollars, and its Python code formats the number like a price tag before starting a scriptwriting agent. The limit goes out as `"25.00"` and is rejected.

A session budget in Claude Managed Agents (beta, header `managed-agents-2026-04-01`) is a hard spend ceiling, and the `amount` inside its `max_list_cost` has a strict form. It is a string containing a whole number of US cents, greater than zero, with no leading zeros. That rules out `"25.00"`, a zero-padded `"02500"` and `"0"`. Converting to integer cents first produces a valid value:

```python
limit_dollars = 25
budget = {
    "type": "limit",
    "max_list_cost": {"amount": str(limit_dollars * 100), "currency": "USD"},
}  # amount is "2500"
```

The field is a string instead of a number so that float rounding is never applied to the cap. The dictionary is passed as `budget` at session creation.